Compaction at a token threshold on the Claude API puts a constraint on any async tool call that was running when it happened. That call and its latest result must stay as they are in `messages` (`Messages` in C# and Go). Results that arrive later are sent in new blocks. Editing or removing the call afterward is one cause, though not the only one, of the error that includes `The block is bound to a different conversation`.